**`stop_reason: "refusal"`**

`refusal` is one of the `stop_reason` values returned by the beta Claude Messages API. It means that streaming classifiers intervened to handle a possible policy violation. Structured information about a refusal is described by the `stop_details` object of `type: "refusal"`, whose fields include the policy `category` and a human-readable `explanation`. Either of those two fields can be `null`, and the explanation text is not guaranteed to be stable.